**Rotating an organization's own tips in Claude Code**

An organization can have its own tips rotate next to Claude Code's built-in ones as of release 2.1.247. Each tip entry has four fields, written as `{id, text, cooldownSessions, priority}`. The release added `tipsFile` and `label` at the same time as those entries. All three additions belong to one setting, whose name is `spinnerTipsOverride`.